**Four misconceptions about sending Claude traces to other platforms**

OpenTelemetry is a vendor-neutral standard for traces, the records that follow a request through each step. The Claude API and the Anthropic SDK can export traces of Messages API requests, tool uses and Managed Agents sessions. Developers choosing a destination sometimes start from one of these mistaken beliefs.

**"Only partners can receive the traces."** Partnership is not a condition. If a developer's platform accepts the OpenTelemetry Protocol (OTLP), Claude API and Anthropic SDK traces can be sent to it even though Anthropic does not name it as a partner.

**"There are only a handful of partners."** There are 19. Grouped in three runs, they are Sentry, Raindrop, LangSmith, Langfuse, Braintrust and Arize AI; then Datadog, Dynatrace, Elastic, Grafana Cloud, Honeycomb, New Relic, Splunk and Amazon CloudWatch Omni; and finally Databricks, Snowflake, Mixpanel, PostHog and Pydantic Logfire.

**"No partner is open source."** Two are described in open-source terms. Langfuse is an open-source platform for observing and evaluating agents. Elastic provides observability built on open source.

**"Every partner describes itself simply as an observability platform."** Descriptions vary. Snowflake, for example, is presented as an agentic control plane, with observability and governance both built in.

The destination is a separate question from where tracing is available. API tracing is supported on the Claude API, Claude Platform on AWS and Claude Models on Google Cloud (Anthropic managed), and setting it up requires Admin permission.